**Accepted values of `workspace_role`**

`workspace_role`, the body parameter that sets a User's new role in the Claude API's beta Update Workspace Member endpoint, takes one of five string values:

- `"workspace_admin"`
- `"workspace_billing"`
- `"workspace_developer"`
- `"workspace_restricted_developer"`
- `"workspace_user"`

These five make up the `BetaWorkspaceRole` type. Each begins with the prefix `workspace_`, so the value for an admin is `"workspace_admin"` and the value for a developer is `"workspace_developer"`.